**Delivery health and test results compared (Claude API telemetry destinations)**

The Claude API gives two views of how a telemetry destination, an OpenTelemetry destination registered for an organization, is responding. One is a record that the API keeps, and the other is a check that a caller triggers.

| | Delivery health | Test result |
|---|---|---|
| Type | `TelemetryDestinationDeliveryHealth` | `TelemetryDestinationTestResult` |
| Describes | The most recent delivery results that the API records | The destination's answer to one test span |
| Timing | Values can lag behind the latest deliveries | Reported in the response to the test request |

**Delivery health.** Besides the record for the whole destination, `TelemetryDestinationSignalDeliveryHealth` holds the most recent results for one signal of the destination, and its values can lag as well. Neither record is reset when the destination's configuration or state changes. In the other direction, a change to these fields does not move the destination's `updated_at`.

**Test result.** A caller requests a test this way:

```
POST /v1/organizations/telemetry_destinations/{destination_id}/test
```

One span called `anthropic.test` goes to the destination with its registered headers. It is sent once and never retried, and the destination's answer is reported back. The HTTP status of the response is 200 both when the destination answered with a 2xx status and when it did not. The outcome sits in `result`, whose type is either `success` or `failure`, and a failure carries its reason in `error`.